**After the merger, do both stacks get the same models?**

Two textbook publishers have merged. One runs its editing tools on AWS, the other on Google Cloud, and a small sales team works on Microsoft's cloud. An engineer has to find out whether all three can standardize on Claude Opus 5.6 (`claude-opus-5-6`) and Claude Sonnet 5.6 (`claude-sonnet-5-6`).

They can. At the December 21, 2026 launch, both models were available on the Claude API and on the same cloud platforms:

- Amazon Bedrock (`bedrock-runtime`)
- Claude Platform on AWS
- Claude Models on Google Cloud (Anthropic managed)
- Claude Models on Google Cloud (Google managed)
- Claude in Microsoft Foundry

For Claude Opus 5.6, cloud platform users were also told to check the data retention requirement: 30 days, unless the organization is eligible to use the model with zero data retention.